**Q: Am I right that NumbersGame Ramp goes beyond summaries, so I can pull up an individual Ramp bill and see its approvals?**

That's correct. Besides spend totals, the NumbersGame Ramp plugin for Claude lets you get to the detail in a client's Ramp business. You can open a single bill together with its approval chain. You can also search four kinds of Ramp records: bills, card transactions, reimbursements and vendors. For accounting reference data, the plugin lists GL accounts (general ledger accounts) and accounting fields. All of this is viewing only: the plugin is read-only, so opening a bill's approval chain doesn't let Claude approve, pay or edit that bill.